**Pull request: reject unsupported models before sending Agent Skills requests**

*What this changes.* Our Python service calls the Messages API with Agent Skills, which are packaged instructions and resources that Claude uses when relevant. Callers pick the model, so this change adds a check against the model IDs that support the feature.

```python
SKILLS_MODELS = {
    # 5-series
    "claude-fable-5-2", "claude-fable-5-1", "claude-fable-5",
    "claude-mythos-5-2", "claude-mythos-5-1", "claude-mythos-5",
    "claude-opus-5-6", "claude-opus-5-5", "claude-opus-5",
    "claude-sonnet-5-6", "claude-sonnet-5-5", "claude-sonnet-5",
    "claude-haiku-5-5",
    # preview
    "claude-mythos-preview",
    # 4-series
    "claude-opus-4-8", "claude-opus-4-7", "claude-opus-4-6",
    "claude-opus-4-5-20251101",
    "claude-sonnet-4-6",
    "claude-haiku-4-5-20251001",
}

def supports_skills(model: str) -> bool:
    return model in SKILLS_MODELS
```

*Notes for reviewers*

1. The set has twenty entries. Thirteen are 5-series IDs: three each for Fable, Mythos, Opus and Sonnet, plus one Haiku, `claude-haiku-5-5`. `claude-mythos-preview` is kept in its own group.
2. The 4-series group has six entries: four Opus models, `claude-sonnet-4-6` and `claude-haiku-4-5-20251001`. The check uses exact matching because a prefix test such as "starts with `claude-opus-4`" would accept IDs that are absent from the supported list.
3. Passing the model check is only part of a valid request. The Messages API expects every Skill to be listed in `container.skills`, identified by its `type` and its `skill_id`.
4. The same request must include the code execution tool. Skills run in that tool's container, so the request builder adds the tool whenever `container.skills` has entries.

*Testing.* Unit tests assert `True` for `claude-opus-4-5-20251101` and `claude-fable-5-2`, and `False` for an empty string.